**Where `self-hosted-files-2026-12-09` is accepted**

`self-hosted-files-2026-12-09`, the beta required for file requests to the preview Files API on a self-hosted Claude Managed Agents server, belongs only in requests sent to that server. The hosted service refuses it. An application that calls both your own server and the hosted service should therefore include the beta for the first and leave it out for the second.